Worried about being cut off, the developer of a brewery inventory tool plans a failure counter that pages someone as errors approach "the limit." The handler returns an occasional 500 when the database is busy, while most notifications succeed.

No such count exists for Claude Managed Agents webhooks. The reason `auto-disabled after sustained delivery failures` is set when deliveries fail continuously for a sustained period. Duration is the trigger, and a single `2xx` response resets the window, so one flaky event cannot disable the endpoint. A more useful alarm watches for an unbroken run of failures.

Scattered errors still have a cost: an event whose attempts all fail, three at most, is dropped without notice. The tolerance also covers only this trigger. A `3xx` response, or a URL resolving to a non-public IP, disables the endpoint immediately.